Once Claude Code's cached server-managed settings have expired and the startup fetch also fails, developers on a saved Team or Enterprise claude.ai login are usually unable to begin a session. Some sessions do start, and these can run without the organization's server-delivered policy, showing a warning that no remote policy applies. Administrators who want Claude Code to exit rather than continue that way set `forceRemoteSettingsRefresh`.